**Q: Claude Duet hit a login page on a website. Do I paste my password into the chat?**

No, there's a dedicated way to enter it. When a site in Claude Duet's cloud browser requests a password, you type it into a separate form on your own device. That form passes the password directly to the browser, an arrangement designed to keep it out of your conversation with Claude Duet. The browser is what Claude Duet, a research preview, uses for sites that have no connector, and while browsing it aims to respect the rules that sites set for agents.